**Why matching on email doesn't keep outsiders out**

A personal account can carry a company address, so `email` is the wrong claim for deciding who may call a self-hosted Claude Managed Agents server through a provider that other organizations share. The issuer entry needs a claim whose values are held only by your own callers. Google's tokens have no groups, so match on `sub` there. With GitHub Actions, a claim such as `repository_owner_id` works. Set the chosen claim as `groups_claim` in the `auth.issuers` entry.